More reps (repeated runs of each case) is the cheapest lever when an eval's noise floor, the half-width of its paired-difference 95% confidence interval, is too large for a Claude API comparison. Paired designs make those reps go further. The remaining levers follow in order of cost: add cases, replace a binary metric with a pairwise or continuous one, or trim to discriminating cases while iterating. That last option comes with a condition, which is a confirmation run on the full set at the end.